**Q: I research Taiwanese law, and I often need to know how a provision changed over time and why. Does Twinkle Hub hold that, or just the current text?**

It holds the history as well. Twinkle Hub, an open data service in the Claude marketplace, covers Taiwan's statute law with full amendment history. It also includes the legislature's stated reasoning for each change, which addresses the question of why a provision was altered.

On the judicial side, Twinkle Hub's Taiwan coverage comprises court judgments, constitutional interpretations and precedents. The service is independent and is not an official government one, and its listing says that the originating agency's published document governs anything with legal effect.